Computer use, the capability that lets Claude click, type, and open apps on a person's screen, is in beta for three plans: Pro, Max, and Ultra. It is offered in two products, Claude Cowork and Claude Code, inside the Claude Desktop application. Both the macOS and the Windows versions of Claude Desktop support it. Team and Enterprise plans don't have access to computer use at this time.